**Endpoint for listing a skill's versions on the Claude platform?**

Send a `GET` request to the skill's versions path. The Claude platform's beta Skills API names this operation List Skill Versions:

```
GET /v1/skills/{skill_id}/versions
```

Replace `{skill_id}` with the identifier of the skill whose versions you want listed. The URL ends at `versions`, with no version segment after it. Adding one turns the request into Get Skill Version, `GET /v1/skills/{skill_id}/versions/{version}`, which retrieves a single version. List Skill Versions shares its path with Create Skill Version, and the method separates the two: `GET` lists versions and `POST` creates one.